# Questions and answers: "Claude Code returned an error result" in the Claude Agent SDK

**When does this message appear?**
It appears when the Claude Code CLI reported an error result before it exited. The Python and TypeScript SDKs both substitute it for the ordinary process-exit error:

```
Claude Code returned an error result: <the CLI's own error report>
```

**Where should debugging begin?**
Start with the text after the colon, which is the CLI's account of what went wrong. Look there before investigating the exit itself.

**What does each language give me to catch?**
Python raises a `ResultError`, and its `data` attribute carries the full error result. TypeScript rejects the message loop with a plain `Error` whose message has the same shape.

**Why does my `except ProcessError` clause in Python catch it?**
`ProcessError` is the exception for a nonzero CLI exit, and `ResultError` subclasses it. A single `except ProcessError` therefore handles both. When they need different treatment, list `ResultError` first. In this sketch, `run_agent` stands for your own code that uses the SDK:

```python
try:
    await run_agent()
except ResultError as e:
    print("Error result:", e.data)
except ProcessError as e:
    print("Exit code:", e.exit_code)
```

**An older Python deployment shows a generic exception here. Why?**
Versions of `claude-agent-sdk` earlier than 0.2.140 raised error-result exits as a plain `Exception` rather than a `ResultError`. Code that relies on catching `ResultError` for these exits needs 0.2.140 or later.